**A message that leaves scripts open**

"Leaves scripts open" describes what your next message does after several kinds of stop in a Claude Managed Agents (beta) session with async tools, including a refusal and a `billing_error` on the primary thread. The agent doesn't have to wait for the scripts: it can read such a message before they end. Acceptance has a separate condition, however. While the workspace doesn't allow the session's inference geography, the API rejects the message.